**product-legal matter-workspace: what arguments?**

In Anthropic's claude-for-legal product-legal plugin, the `matter-workspace` skill, which keeps each client's or engagement's context separate, has the argument hint `<new | list | switch | close | none> [slug]`. The slug is a matter's short name.

```
/product-legal:matter-workspace new <slug>
/product-legal:matter-workspace list
/product-legal:matter-workspace switch <slug>
/product-legal:matter-workspace close <slug>
/product-legal:matter-workspace none
```

Running `new` creates a matter workspace after a short intake, while `list` shows the matters with their status and an active flag. The `switch` subcommand sets the active matter, and `close` archives one. With `none`, you detach from any active matter and work at practice level only.